**On my Mac I manage everything with Homebrew. My understanding is that the language server for Claude Code's csharp-lsp plugin only comes through the `dotnet` command, so I'm stuck with that. True?**

No, Homebrew is a documented option. For macOS, the README of Anthropic's csharp-lsp plugin gives this command to install csharp-ls, the C# language server that the plugin uses:

```bash
brew install csharp-ls
```

It is the alternative rather than the first choice. The README recommends the global .NET tool install, `dotnet tool install --global csharp-ls`, and labels the Homebrew method as being for macOS. Separately from either install method, it lists .NET SDK 6.0 or later under Requirements.